An async call is defined by how its first result looks. On the Claude Messages API, where select models such as Claude Haiku 5.5 support async tools, the first result is the one in the `user` message right after the tool call, and the call is async only when that `tool_result` block has `status: "running"`. From then on the call counts as running. Progress updates, which are later results that also have `status: "running"`, don't change this. The call stops running once its final result, any other `tool_result` block, is in `messages`.